**Q: My plugin needs a local database helper plus two remote services. I believe one config can mix transports. Can you confirm?**

It can. A Claude Code plugin's MCP (Model Context Protocol) configuration may combine servers of different types in one file. The plugin-dev toolkit's server types reference shows three together:

```json
{
  "local-db": {
    "command": "node",
    "args": ["${CLAUDE_PLUGIN_ROOT}/servers/local-db.js", "--db-path", "${CLAUDE_PLUGIN_DATA}/data.db"]
  },
  "cloud-api": {
    "type": "sse",
    "url": "https://mcp.example.com/sse"
  },
  "internal-service": {
    "type": "http",
    "url": "https://api.example.com/mcp",
    "headers": {
      "Authorization": "Bearer ${API_TOKEN}"
    }
  }
}
```

`local-db` is a stdio server run with `node`, with its script under `${CLAUDE_PLUGIN_ROOT}` and its database file under `${CLAUDE_PLUGIN_DATA}`. `cloud-api` connects over SSE (server-sent events), and `internal-service` uses HTTP with a bearer token header.